A cloud session in Claude Managed Agents can receive files, a GitHub repository and persistent memory through one list. That list is `resources[]`, where `file` and `github_repository` entries sit next to entries for memory stores (public beta, text documents kept across sessions). On a self-hosted environment the mix is not possible, since only the memory store type is accepted there. In either setting, the entry must name its kind and identify the store by its `memstore_...` ID. Those two mandatory fields are `type: "memory_store"` and `memory_store_id`, while `access` and `instructions` are optional.